**Destructive issue operations in Sentry**

`DELETE` on Sentry issues runs asynchronously and cannot be undone. A bulk PUT to `/api/0/organizations/{org}/issues/` carries its own risk: when `query=` is the selector instead of `id=`, the change applies to every issue that matches. The sentry-api skill in Anthropic's claude-tag-plugins repository says to double-check the scope of the query with a GET first.

```
GET /api/0/organizations/{org}/issues/?query=is:ignored
PUT /api/0/organizations/{org}/issues/?query=is:ignored
```